**Q: My saved floor layout in claude-for-manufacturing shows two version numbers. I figured they should always match. Is one of them wrong?**

They count different things, so they need not match. In the floor layout contract of Anthropic's claude-for-manufacturing plugin, `Layout version` is an integer that starts at 1 and rises by 1 on every save, and a layout with no version line is version 1. `Contract version` is 2. When it is absent, the layout is read as version 1 with the contract's missing-behavior defaults: rows with no `Read` column are `clear`, and rows with no `Status` column are `proposed`, so they draw no figures until confirmed again. The contract's own example has differing numbers:

```
- **Layout version:** 1
- **Contract version:** 2
```